For Capital Group's view on how to construct a portfolio, on current events or on emerging opportunities, a Claude user can turn to the firm's plugin in the Claude Marketplace. The same Capital Group plugin also covers equities, fixed income, markets and economies. Access depends on having a Capital Ideas Pro account with Capital Group.